**Blocking sites and disabling web fetches in Claude Code**

Keeping Claude Code's WebFetch tool away from a site takes a `WebFetch(domain:...)` rule for it in `deny`. Being prompted for a site instead takes the same kind of rule in `ask`. Neither closes every path to the web: outside the sandbox, with Bash permitted, tools like `curl` and `wget` let Claude contact any URL, and this stays true when WebFetch is off entirely. To switch the tool off completely, list `WebFetch` under `deny` or set the environment variable `CLAUDE_CODE_DISABLE_WEB_FETCH` to `1`.